**How do I query the `VectorIndex` store from the "Building with the Claude API" course, and what comes back?**

Call `search` with the question's embedding and the number of results wanted. Step 5 of the Claude Academy course's retrieval-augmented generation (RAG) example does it in Python like this:

```python
results = store.search(user_embedding, 2)

for doc, distance in results:
    print(distance, "\n", doc["content"][0:200], "\n")
```

`store` is the course's vector store and `user_embedding` is the embedded question. With `2`, the search returns the two most relevant chunks. Each result unpacks into a pair: `doc`, whose `"content"` key holds the chunk's text, and `distance`, a cosine distance where lower means more similar. The loop prints each distance and the first 200 characters of the chunk.